The Gem MCP, which the Gem plugin in the Claude marketplace provides for working with recruiting data in Claude, has eight tools for analytics and reporting:

```
get_metrics_catalog
query_metrics
get_saved_report
get_dashboard
save_dashboard
get_widget
save_widget
delete_widget
```

By name, two concern metrics, one concerns saved reports, two concern dashboards and three concern widgets. They make up a third of the 24 tools on Gem's listing.